**Who clicks "approve" when a scheduled Claude agent runs overnight with nobody watching?**

Nobody, unless you build something that does. A scheduled deployment in Claude Managed Agents (beta header `managed-agents-2026-04-01`) creates its session from a cron trigger, and no client is attached at that moment. When a tool call pauses for approval, the run waits indefinitely. The fix is a webhook handler for `session.status_idled` that answers the pending call.

Async tools add a catch. If the deployment has `async_tools: {"type": "enabled"}`, the `session.status_idled` webhook might not fire for a call that is waiting on approval. Cover that gap by also listing the events of sessions that are `running` and answering the calls you find there.